# Comparison: steps that a Zoom Video SDK app can skip

The Zoom plugin's `build-zoom-video-sdk-app` skill, in anthropics/knowledge-work-plugins, describes two kinds of work that a Zoom Video SDK app does not have to do. One comes before a session and the other concerns its recordings.

## Before the session: no pre-creation

| Aspect | Video SDK | Meeting SDK |
|---|---|---|
| Advance creation | Not required | The meeting is created via API first |
| How it starts | The first participant joins with a topic | Participants join an existing meeting ID |
| Identifier | A topic, any string the developer defines | A meeting ID from the API |
| Scheduling | Not applicable, as sessions are ad-hoc | Meetings can be scheduled |

An app built on the Meeting SDK makes an API call to create the meeting before anyone can join. An app built on the Video SDK omits that call, and it also has no scheduling.

## For recordings: no download code

BYOS (Bring Your Own Storage) is the Video SDK feature that has Zoom save cloud recordings directly to the customer's Amazon S3 bucket. It needs that bucket and a Video SDK account with the Cloud Recording add-on. The skill names three key benefits: setup is config-only, with neither webhook nor download code; recordings are stored directly while recording takes place; and there are zero download bandwidth costs.

The configuration is entered at Developer Portal → Account Settings → General → Communications Content Storage Location. Recordings then appear in S3 under this path structure:

```
Buckets/{bucketName}/cmr/byos/{YYYY}/{MM}/{DD}/{GUID}/cmr_byos/
```